# Design note: labelling authorship in a local session transcript viewer

**Context.** The viewer displays messages from the Claude Compliance API endpoint `GET /v1/compliance/apps/sessions/local/{local_session_id}/messages`. Two fields drive the label beside each message: `provenance`, which records where the content came from, and `model`, which names the model that served an assistant turn.

**Labels by `provenance`.**

| Value | Meaning | Display |
|---|---|---|
| null, assistant message | Verified content Claude produced in this session | The `model` value |
| null, user message | Verified content the client sent in a user turn | "Sent by client" |
| `content_unavailable` | Content cannot be returned, `content` is empty | The `reason` value |
| `client_asserted` | Assistant content supplied by the client as history | "Authorship not verified" |
| `synthetic_marker` | A marker the endpoint generated | "Transcript marker" |
| any other `type` | Unrecognized | Neutral label, no failure |

**User messages are not labelled "human."** Null is the common case, and on a user message it confirms only that the client sent the content. A person did not necessarily write it.

**The two unusual types are not shown as tampering.** Both `client_asserted` and `synthetic_marker` can arise from normal request or client processing, not only from client modification. For `client_asserted`, `content` shows what the model received. That type never occurs on user-role messages.

**A null `model` is expected.** The value comes from the `model` field of the underlying Messages API response. It is null on every user message and on any assistant message whose `provenance` is set. Client-asserted history and synthetic markers were not produced by a model during the session, and the serving model of unavailable content is unknown, so the viewer leaves the model label blank in those cases.